**Capitals stay in the profile ID on Azure**

Copy the user profile ID exactly as issued, uppercase letters included, when marking a customer's key on Azure. The lowercase rule belongs to Google Cloud KMS labels and doesn't apply here. The platform expects a vault URI, a key name and a tenant ID once the key is ready. The ID goes in a tag named `anthropic-efs-user-profile`, set in addition to the organization tag on an Azure Key Vault key used with Enterprise Frontier Safeguards (EFS) on Claude Platform.